**Claude Managed Agents on Amazon Bedrock: do I pay the $0.08 per session-hour that Anthropic lists?**

No. On Amazon Bedrock, AWS bills Claude Managed Agents sessions, and the Managed Agents rates that Anthropic publishes, including the $0.08 USD session-hour runtime rate, don't apply there. An estimate built on Anthropic's figures won't describe a Bedrock bill.

Bedrock is also the exception on availability: Claude Managed Agents isn't available on partner-operated cloud platforms other than Amazon Bedrock. Take care not to confuse Bedrock with Claude Platform on AWS, which bills differently. On Claude Platform on AWS, session token and runtime charges convert to Claude Consumption Units at the standard rate.